Turning off customer-owned storage for a user profile removes the bucket set for every region. The request body that does this contains `"storage": {"type": "disabled"}`. Activating the control, or changing buckets once it is active, uses `"storage": {"type": "enabled"}` instead. Both values go in the `storage` parameter of Update Google-Managed Data Controls, the Claude API's beta endpoint at `POST /v1/user_profiles/{user_profile_id}/providers/google/data_controls`, which manages settings for Claude on Google Cloud's Agent Platform.